A watchdog that cancels a Claude API request whenever the reasoning-token count stays flat for a while can cancel a response that is working correctly. The counts aren't sent on a regular beat, so pauses between them are expected while Claude thinks. Stall detection shouldn't rest on the timing of these values, which are the beta `estimated_tokens` estimates that `thinking_delta` events carry when the `thinking-token-count-2026-05-13` header is sent.